Something odd keeps happening to Léandre, a data analyst: he brushes the `n` key and a Claude Code dialog cancels, even though it never asked a yes-or-no question and never listed `n` as a key. Weeks earlier he had mapped `n` to `confirm:no` in the `Confirmation` context of `~/.claude/keybindings.json`, the context for permission and confirmation dialogs.

That mapping explains it. Claude Code dialogs use `confirm:yes` to accept and `confirm:no` to cancel even when the question isn't yes-or-no. A bare letter such as `y` or `n` bound in this context therefore also acts on dialogs that never show it.

If Léandre wanted the letters only where they are advertised, he can remove the binding. A dialog that shows `y` and `n` as its keys reads those letters itself and needs no binding.